In a planning meeting, a product manager asks how two of the company's systems connect, and nobody in the room knows. Brex knew this difficulty: its complex monorepo, a single repository holding many systems, uses Kotlin and Bazel, and understanding how those systems connect had always been challenging. Claude Code, Anthropic's agentic coding solution, came to serve Brex as an organizational knowledge repository, an "oracle" that answers questions about codebase functionality. Anthropic's October 2025 article called this perhaps the most significant unexpected benefit. Content designer Andy Reed described the change: "Traditionally, a design meeting would involve talking about how something should work, but nobody really understands how the sausage was made. Now I've got the oracle sitting on my other monitor."